`anthropic_skill` is a resource in the Anthropic Terraform provider that manages a Claude skill. A skill here is a directory of files with a file named `SKILL.md` at its root. The provider is in public beta, and Anthropic warns that breaking changes may require updates to a configuration. Its only official source address is `anthropics/anthropic`, and `terraform init` installs it from the Terraform Registry for any configuration that uses this line:

```terraform
source = "anthropics/anthropic"
```